**Connecting Claude without an existing Customer.io account**

People who are new to Customer.io and have no account yet can make one while they are connecting Claude to the service. This statement comes from the Claude marketplace page at claude.com/marketplace/plugins/customer-io. The page is the listing for the Customer.io plugin, which joins Claude and Customer.io by way of the official MCP connector.